**How to request "today so far" from the Claude Code Analytics API in Python**

A manager in Tokyo opens a dashboard at 08:00 local time and wants the current day's Claude Code metrics. The steps below build that request against the Claude Code Analytics API, an Admin API endpoint that needs Admin API credentials.

1. **Derive the date from UTC.** The `starting_at` parameter takes a YYYY-MM-DD string, stands for UTC midnight of that day, and returns that single day only. At 08:00 in Tokyo the UTC calendar still shows the previous date, so a date taken from the local clock names the wrong day.

```python
from datetime import datetime, timezone

day = datetime.now(timezone.utc).strftime("%Y-%m-%d")
url = (
    "https://api.anthropic.com/v1/organizations/usage_report/claude_code"
    f"?starting_at={day}"
)
```

2. **Label the figures as partial.** Anything less than 1 hour old is held out of responses so that paginated results stay consistent. The latest hour of work is therefore absent.

3. **Set expectations about delay.** Activity usually becomes visible within 1 hour after the user finishes it, and what arrives is a daily aggregate, never a live feed.

4. **Query the day again after it closes.** Calls are free of charge, and past data remains accessible with no specified deletion period, so a later request for the same `starting_at` value can replace the partial numbers.

5. **Send live needs elsewhere.** When the manager wants to watch activity as it happens or be alerted, consider Claude Code's OpenTelemetry integration, whose export works on any plan.